Trying out a deployment in Claude Managed Agents (beta) need not wait for the next cron occurrence, and it need not wait for a paused deployment to be unpaused either. An immediate, manually triggered run is available in both situations, and its `trigger_context.type` is `"manual"`. Python and TypeScript developers start one with `client.beta.deployments.run`, which maps to the RunDeployment operation at `POST /v1/deployments/{deployment_id}/run`.